**A dream's `outputs` array**

The `outputs` array of a Claude Managed Agents dream contains the new memory store that the dream wrote. A dream is a batch job that distills session transcripts into such a store. The "Agents that remember" workshop (Code with Claude 2026) retrieves the dream with the preview `ant` CLI, filters `outputs` for the entry of type `memory_store`, saves its ID as `MEM_OUT`, and lists the memories inside. `$DREAM` holds the dream's ID.

```bash
MEM_OUT=$(ant beta:dreams retrieve --dream-id "$DREAM" --format json \
 | jq -r '.outputs[] | select(.type=="memory_store") | .memory_store_id')
echo "MEM_OUT=$MEM_OUT"

ant beta:memory-stores:memories list --memory-store-id "$MEM_OUT"
```